**What kinds of loops can I design in Claude Code?**

*I understand that Claude calls tools over and over until it's done. Is turn-by-turn the only pattern, and where can I learn to design these?*

Turn-based is one pattern of several. Loops designed in Claude Code run from turn-based to goal-based and proactive loops. The practical guide to designing them is the blog post "Loop engineering: getting started with loops", at https://claude.com/blog/getting-started-with-loops.

The behavior that you described is the agentic loop: Claude evaluates your prompt, calls tools to take action, receives the results, and repeats until the task is complete. The Claude Agent SDK runs that same loop. For the wider conceptual picture that isn't specific to the SDK, read "How Claude Code works".